Someone who wants to reach Claude quickly on an iOS device has three system locations to choose from. One is the Lock Screen, another is the Control Center that opens with a swipe down from the upper right side of the screen, and the third is the Action button. The app that can be placed in these three spots is Claude for iOS, and doing so requires iOS 18 or a later version.